# How to collect or switch off OpenTelemetry traces in the Anthropic C# SDK's Foundry package

OpenTelemetry tracing records work as spans, each describing one timed operation, and an application gathers them through a tracer provider that listens to named sources. The Foundry package of the Anthropic C# SDK, `Anthropic.Foundry`, gained native support for this kind of tracing in its client with version 0.8.0, released on 2026-10-14. The steps below follow what that release described.

**1. Check the installed version.** Native tracing arrived in `Anthropic.Foundry` 0.8.0. A project pinned to an earlier version predates the feature and needs an upgrade first.

**2. Register the SDK's source.** To receive the spans that the SDK produces, add this source name to the application's tracer provider, with the trailing asterisk included:

```
com.anthropic.sdk.csharp*
```

**3. Turn tracing off where it is not wanted.** The 0.8.0 release gave two ways to disable it. The first applies when the client is created: initialize it with this setting.

```csharp
OpenTelemetry = false
```

The second is to set the following:

```
ANTHROPIC_OPEN_TELEMETRY=false
```

Either one was offered as a way to disable tracing, so an application can pick whichever suits how it is configured.

Steps 2 and 3 answer different questions. Adding `com.anthropic.sdk.csharp*` is how an application gets the SDK's spans, while `OpenTelemetry = false` and `ANTHROPIC_OPEN_TELEMETRY=false` are how it disables the tracing feature.